**What makes Claude stop and close a Slack thread's session**

Claude ceases work in a Slack thread, and its session there closes, when the message that opened the thread is removed. Among deletions, that top message is the special case for Claude Tag, the app that answers `@Claude` mentions. Removing an ordinary reply goes unnoticed by Claude, while deleting the thread's first message ends the work in that thread and closes the session.